`SKILL.md` is the file that defines a new skill in Anthropic's Claude for Legal repository. It goes at this path:

```
<plugin>/skills/<skill-name>/SKILL.md
```

Its frontmatter uses the fields the existing skills use: `name`, `description` and `argument-hint`. The description is the trigger signal, so it must stay under 1024 characters. Once added, the skill is invoked as `/<plugin>:<skill-name>`. A skill that is purely reference material is marked with:

```
user-invocable: false
```